Marcus, a platform engineer, updated three plugins and wants proof that they all loaded. His habit has been to try each plugin's features one by one.

A quicker check comes from `/reload-plugins` in Claude Code. The command reloads every active plugin and prints a single summary line in this format, with a count in place of each `N`:

```text
Reloaded: N plugins · N skills · N agents · N hooks · N plugin MCP servers · N plugin LSP servers
```

In a session without an interactive terminal, the plugin MCP server count is left out of the line. If any plugin failed to load, Claude Code adds this to the summary:

```text
N errors during load. Run /plugin for details.
```

Marcus can read the counts at a glance, and when the error text appears he opens `/plugin` to see what went wrong.